**How a stored text document is represented on Amazon Bedrock**

A memory store in the Claude API holds text documents, each placed at a path, and each such document is called a memory. When an application on Amazon Bedrock fetches one through the beta Retrieve a Memory endpoint (`GET /anthropic/v1/memory_stores/{memory_store_id}/memories/{memory_id}`), the response describes that document, and the example response marks it with `"type": "memory"`. The name of the returned object type is `BetaManagedAgentsMemory`.